**Capacity planning question. For apps that ran thinking-free, is there one flat token increase for Claude Sonnet 5.6, or does it depend on the workload?**

It depends on the workload. These are the amounts to add to your existing `max_tokens` when running Claude Sonnet 5.6 at `low` effort:

| Use case | Raise `max_tokens` by |
| --- | --- |
| Coding, agents, and documents | About 16,000 |
| Classifiers | About 1,024 |
| Chat and support | About 1,024 |

The room is needed because thinking uses output tokens and can't be disabled on this model.

Check the total afterward. Once the new limit is greater than 21,333, the SDK requires you to stream the response. An agent capped at 6,000 would land around 22,000 and need streaming, while a classifier capped at 200 would land near 1,224 and stay well under the threshold.